A franchise of driving schools has connected many Slack workspaces to Claude. A developer sketches a `while` loop in Python that fetches a batch, checks for more, and fetches again, all to print one inventory.

The loop is unnecessary. The Python SDK's list call for the Claude Tag API (beta, Claude Enterprise organizations only) returns the workspaces connected to Claude Tag, Claude's Slack teammate product, and iterating over the result fetches more pages as needed:

```python
client = anthropic.Anthropic()

workspaces = client.beta.organization.claude_tag.slack_workspaces.list()

for workspace in workspaces:
    print(f"{workspace.id}: {workspace.slack.workspace_id}")
```

Each line pairs the API's ID with Slack's ID. In the raw JSON response, the workspaces sit in a `data` array next to a `next_page` field. The key needs the `read:claude_tag` scope, and the SDK sends the beta header.